**Updating MCP tools, prompts and resources without reconnecting**

An MCP (Model Context Protocol) server may change the tools, prompts or resources it offers while Claude Code is connected to it. From version 2.1.0, dated January 7, 2026, such dynamic changes needed no reconnection. What made this work was newly added support in Claude Code for the MCP notifications called `list_changed`.

```
list_changed
```